An agent in Claude Desktop on third-party (3P) can work with local files, run code on them and call the MCP servers an administrator provisioned while its sandboxed shell has almost no network reach. That setup comes from removing `WebSearch` and `WebFetch` through `disabledBuiltinTools` and leaving the egress allowlist, `allowedEgressHosts`, empty. Two gaps remain. Hosts that a plugin declares for its command-line tool stay reachable from the sandbox, and Code sessions running without Claude Code's sandbox let shell commands contact whatever the network permits.